**Can copied memory notes reach Anthropic under HIPAA?**

Yes, they can. Once memory and project memory from Claude Desktop on a cloud provider are copied into Claude Enterprise on the same computer, tasks running there are able to send those notes to Anthropic, and being HIPAA-ready doesn't prevent the copy. HIPAA-ready status does keep a project's memory from going to the user's Claude account later. The copy happens only where Anthropic has enabled, for that organization, the part of the move called the migration of memory.